Facing a paragraph-long patent claim for a water filter, a law clerk at a small firm wants it broken into pieces that the whole team can refer to consistently. Step 1 of the patent workflow in the `/claim-chart` skill, part of Anthropic's claude-for-legal repository, does this. Claude parses each asserted independent claim into elements, the portions separated by commas or semicolons, and numbers them `[1a]`, `[1b]`, `[1c]`.

The skill tells Claude to keep that numbering stable because it is "the chart's spine."

Mapping doesn't start right away. Claude is told to show the parse to the user and confirm it first. The skill's stated reason is that "A wrong parse poisons every row below it." The clerk gets to check the breakdown before any evidence is matched to it.